**Do files in `/workspace` survive when `cma-dispatcher` suspends a sandbox on the direct path? I'd like to save storage by setting the claim size to zero.**

They survive with a workspace claim and are lost without one. On the direct path (`-claim-mode direct`), `cma-dispatcher` writes a `workspace` claim onto each CMA session's Sandbox, and the controller creates a PersistentVolumeClaim (PVC) owned by that Sandbox, bound to the worker's mount by name. The PVC survives a suspend, is rebound on resume, and is deleted along with the Sandbox.

With `-workspace-claim-size 0`, the mount is backed by an explicit emptyDir instead. `/workspace` then dies with the suspended pod, so a resumed session does not find its earlier files there.